**Questions and Answers: What Zoom's Classic Write Scopes List**

A scope's one-line description and its list of associated APIs do not always suggest the same thing. These answers rely on the classic OAuth scopes reference in the partner-built Zoom plugin's oauth skill, in Anthropic's knowledge-work-plugins repository. A classic scope is a named Zoom permission associated with particular APIs.

**Does `webinar:write` list APIs for retrieving webinars?**
It does not. Its description is "View and manage your webinars", and that of `webinar:write:admin` is "View and manage all user Webinars", yet the 30 APIs that the two share contain no Get or List entry.

**What can those scopes do with polls and surveys?**
Webinar polls can be created, updated and deleted. A webinar survey can be updated or deleted.

**Which branding tasks do they cover?**
They cover three kinds of branding. Name tags can be created, updated and deleted. The wallpaper can be uploaded and deleted. Virtual backgrounds can be uploaded and deleted, and one can be set as the webinar's default.

**Which APIs sit under `whiteboard:write`?**
There are two: Create a new whiteboard and Delete a whiteboard. The description, "Update or trash my whiteboard", does not mention creation, and neither listed API is an update.

**How does an app look up whiteboards?**
List all whiteboards and Get a whiteboard are the two APIs associated with `whiteboard:read`, described as "Get my whiteboard(s)". The same two appear under `whiteboard:read:admin`, described as "Get account's whiteboard(s)".